**The Claude Code Task tool in a hill-climbing round**

The Claude Code Task tool is what spawns the analyzer during eval hill-climbing, the process of improving a Claude-powered app over repeated eval runs. A round that needs analysis gets exactly one analyzer subagent, newly created, which reads train-split traces and proposes a change. It is not carried over to the following round. Starting fresh each time means the outer session running the loop does not accumulate transcript content in its own context.